**Q: Does the scientific-problem-selection workflow in Anthropic's Bio-Research plugin look at the literature while I'm still brainstorming? And what if no idea grabs me?**

It does. In the complete workflow described by Skill 9, Phase 2 (Ideation) includes Literature Integration Point 1, the first of the workflow's built-in literature searches. It searches PubMed for precedents and adjacent work, assesses how general the problem is, identifies methodological advances and determines the level of competition.

Your second question is what the phase's checkpoint covers. It asks, "Do you have a clear, specific idea that excites you?" When the answer is no, you iterate on the intuition pumps, the ideation exercises worked through earlier in that phase.